At least 8-12 data points are needed before a charted marketing metric shows a meaningful trend. From that chart, the analyst determines the direction (upward, downward, flat or cyclical) and whether the rate of change is speeding up or slowing down. Campaign launches, product changes and market events are then overlaid, the metric is checked against benchmarks or targets, and correlations with other metrics are identified. Hypotheses about causation come last, along with tests planned to validate them. This seven-step sequence is the trend analysis process of the `/performance-report` skill in Anthropic's marketing plugin.